`/v1/environments`, along with `/v1/agents` and `/v1/sessions`, is a Claude API endpoint governed by the data handling terms of Claude Managed Agents (beta). Under those terms the three endpoints are not eligible for HIPAA. They are also not eligible for zero data retention (ZDR), with the exception that self-hosted Managed Agents is eligible under Legacy ZDR.